**Runbook: picking up an outcome session someone else left behind**

Use this when you inherit a session ID from Claude Managed Agents (beta) and nobody was watching its event stream. The session was running an outcome, which is a task that the agent revises until a grader accepts it against a rubric or the run ends another way.

**1. Read the recorded results.** No stream is needed. The session object carries `outcome_evaluations`, and every entry has an `outcome_id` and a `result`. With the Python SDK, where `session_id` is the inherited ID:

```python
session = client.beta.sessions.retrieve(session_id)
for ev in session.outcome_evaluations:
    print(ev.outcome_id, ev.result)
```

**2. Interpret `interrupted`.** This value means a `user.interrupt` arrived while the outcome was active. Such an interrupt pauses the outcome and leaves the session `idle`. If a colleague says they interrupted but no such result shows, check whether the session was paused at its budget at the time, since interrupts do not take effect there.

**3. Collect what was produced.** With the session idle, call the Files API's `files.list` with `scope_id` equal to the session ID, and include the `managed-agents-2026-04-01` header, which `scope_id` requires. This covers files that the agent wrote to `/mnt/session/outputs/`; a self-hosted sandbox lacks that directory.

**4. Reuse the session.** A terminal result (`satisfied`, `max_iterations_reached`, `failed` or `interrupted`) does not retire it. Ask the agent in a conversational turn what remains, or send a fresh `user.define_outcome`. The earlier history stays with the session across chained outcomes, so there is no need to start over in a new one.